**Example issuer JSON for Idira SWA on Claude Platform, please. I'm unsure what goes under `jwks`.**

Set `jwks` to `discovery` mode. A federation issuer for Idira Secure Workload Access (SWA), used in Workload Identity Federation with the Claude API, looks like this:

```json
{
  "name": "swa-prod",
  "issuer_url": "https://acme.secretsmgr.cyberark.cloud/api/swa/trust-domains/prod.example.com",
  "jwks": { "type": "discovery" }
}
```

The `issuer_url` is your SWA trust domain's issuer URL. In this example `acme` is the tenant subdomain and `prod.example.com` is the trust domain name, so substitute your own. The URL doesn't end in `/.well-known/openid-configuration`; that suffix belongs to the discovery URL and is removed to get the issuer URL. These values apply both in the Claude Console wizard and through the Admin API.